At a logistics company, some dispatchers run recently updated AI apps while others are on older ones. Hannah maintains the team's weather server and fears she must ship two builds, one for each generation of app.

One build is enough when the Model Context Protocol (MCP) server is started with `serveStdio` from the TypeScript SDK. That function serves over stdio (standard input and output) and negotiates the protocol revision separately with each client that connects. The same server therefore answers clients on the 2026-07-28 revision and clients that still open with the 2025-era `initialize` handshake.

```typescript
// One factory serves both protocol eras.
serveStdio(buildServer, {
  onerror: (error) => {
    console.error("Weather MCP Server error:", error);
  },
});
```

`buildServer` is Hannah's factory, a function that returns a new `McpServer` with her tools registered each time it is called.